**Q: I'm starting at a new company soon and the codebase is enormous. How would an AI coding agent help me get up to speed?**

By letting you ask questions of the code. Anthropic's guide on scaling agentic coding across an organization lists faster onboarding as one use of agentic coding tools, which it defines as AI systems acting as autonomous coding agents that can understand context. According to the guide, new engineers can explore and understand complex codebases simply by asking questions. It names three subjects for those questions: the architecture, the dependencies, and the implementation details. You might ask how the system is structured, what one component depends on, or how a particular feature is implemented.